The webhook that records a new guest's preferences for a boutique hotel's agent sometimes fires twice. The first delivery succeeds, and the second comes back as HTTP `409`. The developer had expected the repeat to replace the saved note silently.

Claude Managed Agents memory stores (beta, header `agent-memory-2026-07-22`) do not overwrite on create. `memories.create` in the Python and TypeScript SDKs, which calls `POST /v1/memory_stores/{memory_store_id}/memories`, places a text document (a memory) at a `path`. If another memory already holds that path, the request fails with `409` and the error `memory_path_conflict_error`.

The error includes `conflicting_memory_id`, which names the memory occupying the path. The webhook handler can treat the conflict as a duplicate delivery and stop. When the second payload really carries newer preferences, it can send them to that ID through UpdateMemory, `POST /v1/memory_stores/{memory_store_id}/memories/{memory_id}`.